**Q: We're two founders with a small budget, prototyping a tool that will handle lots of simple, repetitive requests. Would we regret beginning on the lower-cost Claude model?**

Your situation fits the efficiency-first approach, where you start on Claude Haiku 5.5 and upgrade only if testing reveals a specific capability gap. That approach is best for four kinds of work:

* Initial prototyping and development
* Applications with tight latency requirements
* Cost-sensitive implementations
* High-volume, straightforward tasks

You've described three of the four. Starting this way lets you iterate quickly and keeps development costs lower, and it's often sufficient for many common applications. "Often" still leaves room for exceptions, so test your use case thoroughly and check the results against your requirements.